An English-language specialist supports students spread across all three groups of a science class. She asks whether help with starting sentences goes only to the group working below grade level.

It goes to everyone. Each science worksheet from Anthropic's `k12-lesson-differentiation` skill, whether Group A, Group B or Group C, has the line "You can use these sentence supports:" just after the vocabulary. Two supports follow:

- "I claim ____. My evidence is ____. This supports my claim because ____."
- "I thought ____ but I observed ____. Now I think ____."

The first follows the Claim / Evidence / Reasoning structure. The second sets an earlier idea against what the student observed. The supports are pulled from the skill's `shared` content, which keeps them identical across the Below, At and Above tiers.